Suppose one account at a solar-installation quoting service starts editing security sign-offs one after another during a lunch break. Each edit looks ordinary alone, and the security engineer cares about the pace.

Anthropic's sample burst rule for Security posture handles this. It reads Compliance API Activity Feed activities stored in a security information and event management (SIEM) system, keeps attestation (sign-off) changes made by people, groups them per organization and person, and counts them:

```sql
type == "org_security_control_attestation_updated"
AND actor.type == "user_actor"
| group by organization_uuid, actor.user_id over a sliding 1 hour of created_at
| where count(distinct id) >= 10
```

The threshold of 10 and the 1-hour window are only examples. The engineer picks both from the organization's own activity, so that the alert means more changes than usual there. It should alert only for groups holding an activity stored since the rule's last run.